Saying "Hello, Claude" to `claude-opus-5-6` through the Claude API needs no JSON body written by hand. A model ID, a token limit of 1024 and the message each go in a flag:

```bash
ant messages create --model claude-opus-5-6 --max-tokens 1024 --message '{role: user, content: "Hello, Claude"}'
```

Installation and authentication of the `ant` CLI come first. The subcommand that then reaches the Messages API is `messages create`.